**First use comes before per-message sessions**

Giving each new top-level Slack message its own Claude session can't be arranged in a channel where Claude hasn't been used yet, and setting the channel up in the same Claude Tag API request doesn't change that. Code channels (those started from another channel) are excluded too, as are channels shared across workspaces or with another organization. Beyond those cases, the organization itself might lack the mode. In the API (beta, Claude Enterprise only), this reply mode is `thread`.